A Zoom transcription bot needs an object that receives raw meeting audio and stays connected to a transcription service while it does so. The Zoom plugin in anthropics/knowledge-work-plugins handles this in Step 5 of its Linux transcription bot guide by tying the connection to the object's lifetime: `transcription_client.connect()` runs on construction, and `transcription_client.disconnect()` runs on destruction. To receive audio, the object derives from the Meeting SDK interface `IZoomSDKAudioRawDataDelegate`. The resulting C++ class is named `TranscriptionAudioDelegate`.

```cpp
class TranscriptionAudioDelegate : public IZoomSDKAudioRawDataDelegate {
```